**When an organization's artifacts and their links stop opening**

If the creator of an artifact in a Claude Team or Enterprise organization can't open, edit, download, share or restart it, and its public link and email invitation links have also gone dead, one cause is an admin switching off Artifacts in Organization settings > Artifacts. The artifacts still exist, because that switch deletes nothing. Shared links resume working once the setting is turned on again. Legacy and live artifacts aren't blocked by this switch.